**How should I write up a preserved-thinking audit so the numbers mean something, and how do I stage the fixes?**

Report breaks rather than entries. On the Claude API, a thinking block made stale by a history edit fails again on every later request, so an entries-per-request figure only rises with conversation length. One edit at turn 3 of a 40-turn chat keeps generating entries to the end. List the conversations that have a first break and the turn where it happened.

Stage the fixes one cause per diff and re-measure after each. If two causes are fixed in the same diff, you can't tell which one produced the improvement, and you can't revert one without the other.